**Avoiding billed reviews during shutdown**

Billed reviews can still start on GitHub pull requests after Code Review has been switched off, because an approval policy is able to request them there. To prevent that, the agent that runs the policy, Claude Approvals, is disabled first. PR Steward comes second and Code Review comes last. This sequence is the correct way to turn off Claude Ship, the name for these three agents.